Printing the ID and name of every plugin that a Claude Enterprise organization owns takes one `for` loop in Python, even when there are more than 20 of them. No page-tracking code is required, because the Anthropic Python SDK fetches the next page automatically while the loop runs.

```python
client = anthropic.Anthropic()

plugins = client.organization.plugins.list(owner_type="organization", limit=20)

# Automatically fetches more pages as needed.
for plugin in plugins:
    print(f"{plugin.id}: {plugin.name}")
```

The Plugins API method doing the work is `client.organization.plugins.list`, and the key needs `read:plugins`.